The `order` query parameter sets the sort direction, `asc` or `desc`, on the Claude Managed Agents (beta) list endpoints that support sorting. Its value gets encoded into the cursor that the response returns, which ties that cursor to the direction. A later request that passes the cursor as `page` along with a different `order` returns 400. The rule lasts as long as cursors from that listing are in use:

```
Request 1: ?order=asc
Request 2: ?order=asc&page=<next_page from request 1>     accepted
Request 2: ?order=desc&page=<next_page from request 1>    returns 400
```